Skills, your own commands, and prompt-expanding built-ins such as `/init` all dispatch when entered in Claude Code agent view (research preview): each is sent to a new background session as its first prompt. A recurring task packaged as a skill can therefore be started from agent view repeatedly with no retyping. A built-in command that can't run there produces the hint `isn't available in agent view`, meaning that it didn't run. Attach to a session, which opens its full conversation, and enter the command there. What you typed stays in the input beside the hint for editing.